**Trading request size against image quality with Claude vision**

A developer who wants lower latency on image requests can cut the number of bytes sent. Doing so carries a risk: artifacts may appear that degrade how well a model like Claude Sonnet 5.6 interprets the picture, and repeated rounds of compression raise that risk. Words in an aggressively compressed JPEG may become hard to make out. Looking at the exact files submitted to the Claude API shows whether the quality is still adequate for the job. The technique being tuned here is lossy image compression, with JPEG and lossy-mode WebP as example formats.